**Why a subagent ignored `CLAUDE_CODE_SUBAGENT_MODEL`**

Suppose `CLAUDE_CODE_SUBAGENT_MODEL` is set to `haiku`, without `CLAUDE_CODE_SUBAGENT_MODEL_FORCE`, yet a Claude Code subagent defined with `model: inherit` runs on the main conversation's model. That result follows from the subagent model order. The environment variable ranks third, below the definition's `model` field (second, `inherit` included) and the per-invocation `model` parameter that Claude may supply at launch (first). Only when none of those three is set does the fourth choice apply: the main conversation's model, or the spawning subagent's model in the nested case.